**From calendar to HubSpot queue, in order**

Planning comes first and scheduling comes last when a boutique's approved brief is turned into a social campaign in one of Anthropic's small-business plugin examples. A posting calendar is drawn up, the visual assets are then generated in Canva, captions are drafted for the posts, and everything is finally staged in HubSpot. These steps are numbered Stage 1 through Stage 4 in "Retail Boutique Brief → Campaign", the worked example for the plugin's canva-creator skill.